A deployed Claude Managed Agents MCP server stays down until `ALLOWED_HOSTS` contains its public hostname, because the container image sets `HOST=0.0.0.0` and startup on a non-loopback host is refused without that setting. `ALLOWED_HOSTS` goes in as a platform secret together with `ALLOWED_AGENT_IDS`, `MANAGED_AGENTS_MCP_TOKEN`, `CLAUDE_ENVIRONMENT_ID` and `ANTHROPIC_API_KEY`, and TLS termination belongs in front of the server. These are the deployment steps for Anthropic's `mcp-server-typescript` quickstart, whose `Dockerfile` is aimed at Cloud Run, Render, Railway and Fly.